**Q: Cowork and Chat aren't picking up `~/.claude/CLAUDE.md` anymore. Our allowed folder list includes the home directory, so shouldn't it be covered?**

Listing the home folder is the cause. Claude Desktop v18.19841.1 (2026-12-01) changed `allowedWorkspaceFolders` so that, where the list holds the home folder or a folder above it, Cowork and Chat do not load `~/.claude/CLAUDE.md` or `~/.claude/rules`. Check whether your list has an entry for home or for one of its parent folders.

The same release carried a note for SSH hosts. If a listed folder on an SSH host is a symbolic link and it stops working, check where the link leads and list the project folders at that location.